The `tool_choice` parameter had two unsupported types on Claude Opus 5.5 (`claude-opus-5-5`) at its release on September 22, 2026: `any` and `tool`. Either one returned a 400 error, the same behavior as on Claude Fable 5.1. Requests to Claude Opus 5.5 should instead set the `tool_choice` type to `auto` and pair it with strict tool use.